**Starting a trial worker for a self-hosted Claude Managed Agents server**

*`cma-server-admin bootstrap` printed a start command. Do I just paste it to try a worker locally?*

Use a different command for a local experiment. Open a new shell where `ANTHROPIC_API_KEY` isn't set, which keeps the server API key out of the worker's variables. Run the three printed `export` lines for `ANTHROPIC_BASE_URL`, `ANTHROPIC_ENVIRONMENT_ID` and `ANTHROPIC_ENVIRONMENT_KEY`. Then run:

```bash
mkdir -p "$HOME/cma-workspace" "$HOME/.config/cma"
cat > "$HOME/.config/cma/worker.inputrc" <<'EOF'
$include /etc/inputrc
set disable-completion on
EOF
histchars= HISTFILE=/dev/null INPUTRC="$HOME/.config/cma/worker.inputrc" \
  ant beta:worker poll --workdir "$HOME/cma-workspace"
```

The `mkdir -p` step matters because the worker doesn't create its working directory.